A request such as "Add tests for the billing class" reaches a Claude Managed Agents agent as a text block inside an event. With Anthropic's PHP SDK, place the block in a `content` list, mark the event `user.message`, and pass it with the session ID to `$client->beta->sessions->events->send()`. Look for the answer on the session's event stream under the type `agent.message`.

```php
$task = [
    'type' => 'user.message',
    'content' => [['type' => 'text', 'text' => 'Add tests for the billing class']],
];
$client->beta->sessions->events->send($session->id, events: [$task]);
```